Providing the browser or the desktop is your job when you build a Claude agent that acts on a screen with Anthropic's Python or TypeScript SDK. You also bring a driver to operate that environment. In return, the SDK handles the loop and runs the checks you set up, such as a URL policy for `navigate`. This two-part arrangement is how the browser toolset and the computer toolset work, and both are in beta.